Is an API key the only way for a Java program to authenticate with the Claude API? It is not. The client does need some credential, or the API answers with a 401 error, but the Anthropic Java SDK accepts more than a Developer API key passed to `apiKey()`. The `authToken()` builder method takes an access token, and `fromEnv()` can locate a credential without either method being called, from a CLI sign-in or from Workload Identity Federation.